Once an agent has finished a report, the team may need a link to it in Slack and a review task in Asana. An agent built on Claude Managed Agents can take both steps itself because the product includes connections to services like these. Those connections use MCP: the agent reaches each service through an MCP server.